Among predefined roles, `roles/claude.admin` is the only one that grants the permissions for reading usage and cost data on Claude Models on Google Cloud (Anthropic managed). It covers the beta usage and cost analytics endpoints, which need `usageAnalytics.list` for `/usage` and `costAnalytics.list` for `/cost`, and the legacy usage report `GET /v1/organizations/usage_report/messages`. These calls authenticate with Google Cloud credentials and go to the organization-level base URL.